Knowing which bank-feed lines have and have not been matched is only part of a Xero month-end close; the coded detail lives on bills and invoices. For that reason Anthropic's month-end-prep skill, in the Small Business plugin, does not let the bank queue stand in for the month's full register. The tool behind that queue is `get_bank_account_transactions`, and its description in the Xero connector likewise warns against using it as the monthly register.